Halfway through chasing a bug in a payments service, Wei has Claude Code read an enormous log file. Work stops with a message she has never seen:

```
Autocompact is thrashing: the context refilled to the limit...
```

She assumes that the automatic cleanup of the conversation has broken. The message means something different. Claude Code's automatic compaction, which reduces the size of the context, actually succeeded. The trouble is that the context immediately refilled to the limit, and this happened several times in a row.

One cause is a large file or a large tool output, and Wei's log file fits that description. A direct response is to ask Claude to read the file in smaller chunks, such as a specific line range, instead of the whole file at once.